After your application has answered the last tool request and Claude's code has run to its end, the Claude API response includes the script's standard output, standard error and return code. The block that carries them refers to the code execution call by its `srvtoolu_...` ID in `tool_use_id`.

```json
{
  "type": "code_execution_tool_result",
  "tool_use_id": "srvtoolu_abc123",
  "content": {
    "type": "code_execution_result",
    "stdout": "Top region: West with $45,000 in revenue",
    "stderr": "",
    "return_code": 0,
    "content": []
  }
}
```

In programmatic tool calling, which needs `code_execution_20260120` or a later version, this block is `code_execution_tool_result`, and the nested object with `stdout`, `stderr`, `return_code` and `content` is `code_execution_result`.